Thousands of members visit a knitting-pattern marketplace's login page daily, and the developer is about to deploy a Claude login option there so he can try registration through the connector. In the Claude Console, **Who can link** on his OAuth app's **Settings** tab reads **Test users only**.

Under that setting, testing sign-up from your connector (part of Signing in with Claude, in beta) calls for three preparations before the deployment. He adds the email address of the Claude account he will test with to the **Test users** list. He shows the Claude sign-in button only to his test users, for example by checking a cookie; otherwise, everyone who visits the login page sees a button that fails for them. He also makes sure that the login page recognizes the browser he will use as a tester's browser.